**I'm scripting Anthropic's Usage and Cost Analytics API with curl. Anything special to set, or should I just use an SDK?**

With curl there are two things to add. The API is in beta, so every request needs `anthropic-beta: analytics-usage-cost-2026-08-24`, including requests for later pages. You also need `--globoff`, because parameter names such as `group_by[]` contain brackets.

```bash
curl --globoff \
  "https://api.anthropic.com/v1/organizations/analytics/usage?starting_at=$START&group_by[]=model" \
  -H "x-api-key: $ANTHROPIC_API_KEY" \
  -H "anthropic-beta: analytics-usage-cost-2026-08-24"
```

The SDKs and the `ant` CLI attach that beta header themselves and fetch further pages for you. In the PHP SDK you get the automatic paging through `pagingEachItem()`, and in the Ruby SDK through `auto_paging_each`.